**Next.js, Yarn, port 3000. What should the preview config for Claude Desktop look like?**

Put this in `.claude/launch.json`, at the root of the folder you selected when starting the Code tab session:

```json
{
  "version": "0.0.1",
  "configurations": [
    {
      "name": "web",
      "runtimeExecutable": "yarn",
      "runtimeArgs": ["dev"],
      "port": 3000
    }
  ]
}
```

The `name` is a unique identifier for the server. `runtimeExecutable` selects Yarn as the command, and `runtimeArgs` supplies `dev`, so together they run `yarn dev`. The `port` field tells Claude that the Next.js app listens on 3000, and the preview opens `http://localhost:3000`. Claude detects dev server setups automatically and stores them in this file, so you may find an existing entry to edit.